Your own clones are at risk if a Claude Code self-hosted runner works in the directory that holds them. The runner assumes that anything at `<repo-owner>/<repo>` under its base directory is its own checkout, so it may reset that clone and overwrite or delete files there. Give it a location that nothing else uses, never your home directory. That location must be an absolute path the runner can create or write to, and it becomes the home of repository checkouts and per-session directories. You set it with the `--base-dir` flag on `claude self-hosted-runner`. Self-hosted environments are in public beta for Team and Enterprise plans.